`operation` appears in two places in List Memory Versions, the beta Amazon Bedrock endpoint for Claude Managed Agents memory stores. As a field on each memory version, it states which kind of change the version records: `created`, `modified` or `deleted`. As an optional query parameter, it limits the response to versions that record the chosen kind of change.

```http
GET /anthropic/v1/memory_stores/{memory_store_id}/memory_versions?operation=modified
```